**Avoiding empty text blocks when forwarding MCP results to Claude**

An empty text block is rejected by the Anthropic Messages API, which matters to any client that relays Model Context Protocol (MCP) tool output to Claude. MCP's TypeScript client tutorial, written for TypeScript MCP SDK 2.0.0 or higher, first converts every block of the tool result and then discards the text blocks that equal `""`. A block survives if it is not of type `text` or if its text is non-empty:

```typescript
content.filter((block) => block.type !== "text" || block.text !== "")
```

This filter sits inside the `toolResultContent` function, after the conversion loop.